**I'm moving code from the Text Completions API to Claude's Messages API. Do I keep sticking my system prompt at the top of the prompt text?**

No, the two APIs take it differently. With the Text Completions API, the system prompt is plain text placed before the first `\n\nHuman:` turn:

```
"You are a support assistant.\n\nHuman: Hi\n\nAssistant:"
```

With the Messages API, you move that text into a dedicated `system` parameter in the request. In this example, "You are a support assistant." becomes the value of `system`. This distinction appears in the evaluation answers of the Claude Cookbook guide "Retrieval augmented generation", dated July 2, 2024.